Ready to delete the whole registration and start fresh, the developer of a chess-coaching analyzer pauses. No club has been billed since a service account was archived, new clubs can't finish connecting, and the Claude Console says that the account no longer exists.

The archived account was the app's operator service account in Linked billing, the beta Claude API feature that charges customers' own Claude organizations. Until the app has a new operator, nothing can bill as the app and `auth.claude.com` refuses every code exchange. The Console displays a **Delete app** button, but deleting isn't necessary: the existing app recovers by unlinking customers in the Console, setting a new operator, and having customers link again.

One case can't be fixed in the Console. If the app's default workspace is archived too, no new service account can be selected, and the developer must contact Anthropic support.